# Reader mailbag: shrinking the toolset footprint

*My Claude Messages API app declares `computer_toolset_20260801` on every request, but many conversations never touch the desktop. I tried disabling all the members for those conversations and the request was rejected. What are my options?*

That entry is a client toolset, one declaration covering a fixed group of member tools, and its `configs` field adjusts members individually. There are three ways to make it smaller.

**Remove it.** When a conversation needs no desktop access, leave the entry out of `tools`. The API refuses a `configs` that disables every member, which is the failure you hit.

**Trim it.** Disable particular members and they disappear from the tools Claude receives. Anything you don't list keeps its defaults, just as if you had passed `{}` or restated the default. Keep a fallback that returns an error `tool_result` in case Claude names a disabled member. Spell keys carefully, because an unknown member name is rejected, and so is any member field other than `enabled` or `defer_loading`.

**Defer it.** Set `defer_loading` on every enabled member so the toolset loads on demand. Two obligations follow. The request must also declare a tool search tool that is not deferred, since nothing else can surface the toolset. And the prompt-cache breakpoint has to move: take `cache_control` off the toolset entry and place it on a non-deferred tool, because the cached prefix excludes deferred definitions.